**Is there a lightweight way to trial a newer model on a single run? Our Claude Managed Agents agent is shared by three teams, and I'd rather not publish a version just for an experiment.**

Create the experimental session with an overrides object. In Claude Managed Agents (beta), a session is one instance of an agent running in an environment. When its `agent` parameter is an object with `type: "agent_with_overrides"`, you can swap the model or grant an extra tool for that session alone. No agent version is created, the agent resource is left as it was, and sessions started by the other teams keep their usual configuration. With the Python SDK:

```python
trial = client.beta.sessions.create(
    agent={
        "type": "agent_with_overrides",
        "id": agent.id,
        "model": {"id": "claude-opus-5-6"},
    },
    environment_id=environment.id,
)
```

On Amazon Bedrock, most samples of this kind need changes.